**When a request with no running call still falls under async tool rules**

A Claude Messages API request can carry no running result at all and still be subject to the restrictions on async tools, such as needing a model that supports them. Having the wait tool in the request is sufficient. So is a late result, which is a `tool_result` sent after an earlier result for the same call. A running result (`status: "running"`) is the third trigger, and a request with any of these counts as one that uses async tools.